**Edited history is checked on Bedrock, AWS, Google Cloud and Foundry**

Reaching Claude through a cloud provider does not exempt an app from validation of replayed thinking blocks. On Microsoft Foundry, Google Cloud, Claude Platform on AWS and Amazon Bedrock, the outcome appears only in the response, as it does everywhere else. A successful 200 response may or may not carry the diagnosis header, since forwarding it is each platform's decision. Beta names are identical wherever a related beta is offered, though availability should be confirmed per platform. The mechanism is the preserved-thinking check, which applies to models including Claude Fable 5.2 and Claude Haiku 5.5.